A Specification Enhancement Proposal (SEP) for the Model Context Protocol (MCP) takes the form of a pull request to `seps/`, so filing one as an issue is the wrong route. Other work in the modelcontextprotocol/modelcontextprotocol repository does belong in the tracker. A bug that can be reproduced, a documentation task with a defined scope, or a CI or release task is submitted through the issue forms in GitHub Issues.